A ferry operator's Java timetable assistant reaches Claude through a gateway run by an outside contractor. The gateway identifies clients by `X-Api-Key`, and the contractor cannot alter it before the operator's upgrade date.

In the Java Anthropic SDK for API version `2026-10-21`, calling `apiKey` on the `AnthropicOkHttpClient` builder sends the key as `Authorization: Bearer <key>`, which this gateway does not read. To keep using the old header, set it directly with `putHeader` on the builder and leave out the `apiKey` call:

```java
AnthropicClient client = AnthropicOkHttpClient.builder()
    .putHeader("X-Api-Key", apiKey)
    .build();
```

Here `putHeader` takes the place of `apiKey`, so the old call should be deleted. The Claude API accepts a key in either header, which means requests forwarded with `X-Api-Key` keep working. The alternative, once the contractor is able, is to change the gateway to use `Authorization`.